A cell biologist filling a spreadsheet with candidate genes, paper by paper, asks whether anyone has let Claude make the selection. The Claude Academy course AI Fluency for Scientists (beta) describes a real case.

A university lab had to choose genes for a screen on primary cilia, the antenna-like structures on cells. One focused screen can cost upwards of $20,000, so only a limited list gets tested. Instead of adding literature candidates to a spreadsheet one at a time, the lab gave Claude the target and asked what should be studied. Its setup went beyond a chat, since Claude worked from a map of how molecules relate to each other. She should treat the result as open: when Anthropic wrote it up, the lab was still testing whether Claude's picks beat the spreadsheet.